A vibration reading can rise for six hours while staying under its alarm limit, and a check for threshold breaches alone would not flag it. Such a reading is described as "a bearing failing in plain sight" in the Claude for Manufacturing plugin's breakdown-diagnosis skill. The example supports the skill's rule for sensor data: over a configurable period leading up to the failure, Claude is to look for trends, step changes and excursions as well as breaches.